An engineer at a textbook publisher has built an improvement for Anthropic's k12-teacher-skills project. Her employer has rights to intellectual property she creates, and this improvement falls within them. Can she still send it in?

Section 4 of the project's Individual Contributor License Agreement (CLA), version 2.2, titled Legal Entitlement, governs her case. Every Contributor represents that they are legally entitled to grant the license the CLA describes. When an employer has rights to intellectual property that includes the Contributions, the Contributor also represents that one of three things is true:

- They have received permission to make Contributions on behalf of that employer.
- The employer has waived such rights for the Contributions to Anthropic.
- The employer has executed a separate Corporate CLA with Anthropic.

The engineer needs one of these in place with the publisher to make the representation truthfully.